**My CI logs are full of status lines and my stdio server's own chatter when I run the MCP Inspector CLI. Can I silence that without losing errors?**

Pass `-q` or `--quiet`. A quiet run is cut down to its result: the payload on stdout, or the error envelope on stderr if it fails. Status lines, advisory warnings and a stdio server's own stderr are all dropped.

Some output survives. Anything you explicitly requested, such as the `--strict` report or the `--oauth-debug` trace, still prints, and so does any OAuth prompt that a human has to answer. When a quiet run fails and the cause isn't obvious, run the same command again without `--quiet`.